Which workspace owns a file, a skill or a Claude Managed Agents session in Claude Models on Google Cloud (Anthropic managed)? The answer depends on the request. Those resources, along with batches and other workspace resources, belong to whichever workspace the request was set to use. A request names its workspace with a value that is particular to that workspace, starts with `wrkspc_`, and looks like `wrkspc_01AbCdEf23GhIj`. This value is the workspace ID.